An eval runner's `grade` output must be a `{metric_id: number}` dict, mapping each metric's id to a numeric score, for the claude-api skill's eval report to display scores. With any other shape, the full viewer's Eval table puts dashes where declared metric columns should have numbers, and the lite report leaves a column blank. The lite symptom is ambiguous, since a blank column also appears when every rep (repeated run) had a non-ok `status`. After correcting `grade`, rebuild the report.